**Can I steer what Claude Code pays attention to when it first scans my repo?**

*I assumed the initial scan was all-or-nothing: you run the setup command and take whatever summary it gives you. Our project has a couple of areas I really care about.*

It isn't all-or-nothing. The command you're describing is `/init`, which has Claude Code scan the codebase (structure, dependencies, commands and coding patterns) and summarize what it finds in a CLAUDE.md file. When you run `/init`, you can add special directions naming the areas you want Claude to focus on. If two parts of your project matter most, say so at that point. Claude reads the resulting CLAUDE.md automatically in later conversations.